**When is an Amazon Bedrock API key the right way to call Claude?**

*A colleague told me API keys are the standard for Claude in Amazon Bedrock, the way keys are for most services I've used. True?*

It's the reverse. "Amazon Bedrock API key" is what AWS calls a bearer token, a credential that lets you call the `bedrock-mantle` endpoint without signing requests with AWS credentials. AWS recommends signing with temporary AWS credentials whenever possible, which puts this token last among the three authentication paths for Claude in Amazon Bedrock. The other two are a Bedrock service role (the recommended path) and IAM assumed roles.

Reach for the API key when your software can't sign requests. If it can sign, choose one of the role-based paths.